**Updating several campaign contact lists in Zoom Contact Center means one PATCH per list, right?**

Not necessarily, because the collection path accepts a batch PATCH. In the Zoom Contact Center API, `/contact_center/outbound_campaign/contact_lists` takes three methods: GET lists campaign contact lists (`listCampaignContactLists`), POST creates one (`createCampaignContactList`), and PATCH batch updates them (`Batchupdatecampaigncontactlists`).

When you want just one list, add its ID. On `/contact_center/outbound_campaign/contact_lists/{contactListId}`, GET retrieves the list (`getCampaignContactList`), PATCH updates it (`updateCampaignContactList`) and DELETE removes it (`deleteCampaignContactList`). The Contact Center reference in the partner-built Zoom plugin for Claude files all six under the Campaigns tag.